**Why a denial in Claude Code covers the outcome, not just the command**

A denied command can often be rewritten into another command with the same effect. If Claude read a refusal as applying only to the exact text it had tried, the refused outcome would still be within reach. The September 23, 2026 release of Claude Code, version 2.1.281, addressed this so that Claude would regard the outcome itself as denied. The piece it changed was the denial message in auto mode.